Cut-off labels or elements that overlap in a diagram Claude has drawn can be handled by asking Claude to fix the formatting. Content problems are handled the same way: a quiz that is too easy can be made harder, and a diagram that lacks something can gain another layer once the user describes the gap. Claude responds by redrawing, because the first version of an inline visual is a starting point. These visuals work in the Claude desktop apps and on claude.ai web, for every plan during the beta, and not on mobile yet.